"How members connect" is a setting on a custom role's Connectors tab in Claude, found under Organization settings > Roles. It is part of Enterprise-managed auth on Team and Enterprise plans and controls how that role's members authenticate to connectors. It has three values. Individually means members sign in with their own accounts. Managed authorization means members connect through the identity source set for each connector. Set per connector lets the admin make the choice separately for each connector.